To have a Keycloak realm recognize a self-hosted Claude Managed Agents deployment as a signer of workload authorization grants, the administrator supplies two things from the deployment: its issuer URL and its key set. The keys are pasted directly into **Validating public key**, and the **Use JWKS URL** option is switched off. Both settings belong to the entry that represents the deployment in the realm, a **JWT Authorization Grant** identity provider.